`usage()` on a Claude Java SDK response returns the object used to verify prompt cache hits. Two of its methods concern caching: `cacheCreationInputTokens()` covers input tokens for cache creation, and `cacheReadInputTokens()` covers input tokens read from the cache. Both are checked after a request with cache control has been sent to the Claude API.

```java
Message response = client.messages().create(params);
System.out.println(response.usage().cacheCreationInputTokens());
System.out.println(response.usage().cacheReadInputTokens());
```

Here `params` is a `MessageCreateParams` that includes a `CacheControlEphemeral`.